`allowedWorkspaceFolders` lists the folders that Claude works in during Claude Desktop Code sessions, and the app keeps Claude's file tools inside them. Plugin files are an exception. A skill can tell Claude to read reference files from its plugin's install folder, and for certain plugins the Read, Grep, and Glob tools can read that folder even though it lies outside the list. Which plugins qualify depends on whether the session is local or over SSH and on the `disableSideloadFlags` setting. Claude's Write and Edit tools are still refused in those folders.